**Where `.claude/skills/verify/SKILL.md` comes from**

A file may appear at `.claude/skills/verify/SKILL.md` in your repo root, or inside the touched package directory of a monorepo, holding the steps that built and drove your app. Later runs and other agents follow those steps. Committing it won't bring a diff every session, because Claude changes it only after it misdirected a run, as with a command that failed or a step that was missing. Its author is Claude Code's `/verify` skill, writing when no recorded recipe existed; the repo-root copy takes the place of the bundled skill.